Priya runs a two-person startup whose tool reads long technical manuals, and she has been trimming inputs because she assumed that very large prompts carry a surcharge. She wants to know whether she can send a whole manual to Claude without paying a higher rate.

Anthropic announced that the 1M-token context window became generally available for Claude Opus 4.6 and Claude Sonnet 4.6 on the Claude Platform. The context window is the amount of material, counted in tokens, that the model can work with at once. Under the announcement, standard pricing applies across the full window for both models, and there is no long-context premium. In Anthropic's words: "One price, full context window." Priya can choose either Opus 4.6 or Sonnet 4.6 and use up to a million tokens at that model's standard rate.